Picture two Claude Messages API requests that are both processed by an Anthropic safety classifier. Nobody at Anthropic ever opens the first one, while a human reviewer later views the second. For an organization with Access Transparency enabled, only the second request leads to an access record in the Compliance API Activity Feed, because classifier runs are not logged as access. The record that the reviewer's view creates has the type `anthropic_access`.